Hiding Claude's reasoning from a Claude API response does not lower the bill. The charge covers the full thinking that Claude performed before it answered, whether or not any thinking text is shown. A team looking for savings therefore gains nothing on price from setting `display` to `"omitted"`, or from picking any other value of the thinking `display` setting.